**How a `Bash` deny rule affects the Monitor tool**

A deny rule written `Bash` or `Bash(*)` affects Claude Code's Monitor tool differently depending on timing. If the rule is in place when the session starts, Claude doesn't have Monitor, so it can't start a WebSocket watch. If you add the rule during a session, on v2.1.319 or later, Claude's next `Monitor` call is refused with this message:

```text
Permission to use Monitor has been denied: it runs code as Bash does, and a rule denies Bash.
```